**Q: Models still fall for prompt injection sometimes. What's the single best defense for an agent?**

Jason Clinton, Anthropic's Deputy CISO, names egress allowlisting as the strongest control against prompt injection in his article "Zero risk isn't the job: a CISO's guide to agentic AI." Prompt injection is when an attacker hides instructions in content the agent reads and the agent follows the attacker instead of the user. Egress allowlisting means that all traffic leaving the agent's execution environment passes through a proxy the environment cannot reconfigure or bypass, and only destinations you chose are reachable. Clinton's reasoning is that an attacker who compromises the agent still has to get data out. When outbound requests can reach only your chosen domains, there is nowhere attacker-controlled to send anything.